**Before and after: a headline-writing prompt rebuilt for Claude prompt caching**

*Before.* A newsroom tool on the Claude Messages API sent a short instruction, two sample headlines and the article. Including just an example or two is a common habit among developers.

*After.* The prompt now has three parts:

| Part | How often it changes | Cache marker |
|---|---|---|
| House style rules, procedures and 25 varied sample headlines | Rarely | On its last block |
| Background notes on the day's running stories | Daily | On its last block |
| The article to be headlined | Every call | None |

*Why more examples.* With prompt caching, a prompt can carry extensive instructions and procedures, and 20+ diverse examples of high-quality answers can give even better performance than one or two.

*Why these parts are cached.* System instructions and background information are stable and reusable, as are large contexts and frequent tool definitions. The team confirmed that the cached text meets the minimum number of tokens for its model and platform.

*Why explicit breakpoints.* An explicit breakpoint is a `cache_control` field placed directly on a content block. Several of them divide a prompt into separate cacheable prefix sections, which suits parts that change at different frequencies. The markers must stay in the same locations on each call. Had the tool been a multi-turn chat, the starting point would have been automatic caching, which manages breakpoints itself.

*Why a longer lifetime.* Editors often submit articles more than 5 minutes apart, so both markers use the 1-hour duration. It costs extra and is available on every platform that supports prompt caching:

```json
"cache_control": {"type": "ephemeral", "ttl": "1h"}
```